After a redesign, a front-end designer at an online language school finds that the embedded Zoom meeting looks scrambled and is partly covered. The redesign introduced a site-wide stylesheet that resets every element and a floating banner that sits above the content.

Both changes appear in the browser and security prerequisites of the Zoom plugin's Meeting SDK runbook, found in Anthropic's knowledge-work-plugins repository. It says to avoid global CSS resets that break Zoom UI layouts, and to make sure that page overlays or z-index values do not hide the meeting container. The designer should look at the reset stylesheet and at how the banner is stacked.

A third prerequisite is conditional. If the app uses advanced media features, the runbook says to validate the cross-origin isolation setup (COOP/COEP) when it is required.